**Reading a user profile listing on the Claude API**

A user profile listing is the result of `GET /v1/user_profiles`, the List User Profiles endpoint in the Claude API's beta reference. It covers the user profiles in your organization, and with no sorting options it puts the newest first. The simplest call sends a version header and an API key as a bearer token:

```bash
curl https://api.anthropic.com/v1/user_profiles \
    -H 'anthropic-version: 2026-10-21' \
    -H "Authorization: Bearer $ANTHROPIC_API_KEY"
```

The response has two top-level fields. `data` is an array of `BetaUserProfile` objects for the current page. `next_page` is either a cursor string that points to the following page or `null` when no results remain. An example response looks like this:

```json
{
  "data": [
    {
      "id": "uprof_011CZkZCu8hGbp5mYRQgUmz9",
      "access_type": "application",
      "created_at": "2026-03-15T10:00:00Z",
      "enforcement_actions": [],
      "enforcement_status": "unrestricted",
      "external_user_details": {
        "account_status": "active",
        "country": "US",
        "email_hash": null,
        "entity_type": "business",
        "name_hash": null,
        "onboarded_at": "2024-11-02T08:15:00Z",
        "reference_id": "user_12345"
      },
      "metadata": {},
      "name": "Example User",
      "policy_attestations": {},
      "programs": {
        "cyber": {
          "requirements": null,
          "status": "active",
          "tiers": {}
        },
        "efs": null
      },
      "type": "user_profile",
      "updated_at": "2026-03-15T10:00:00Z"
    }
  ],
  "next_page": "page_MjAyNS0wNS0xNFQwMDowMDowMFo="
}
```

In this example the profile identifies itself through `type` (`"user_profile"`) and `id`. It also carries `name`, `metadata`, `access_type`, the timestamps `created_at` and `updated_at`, the pair `enforcement_status` and `enforcement_actions`, and `policy_attestations`. Two fields hold further named fields. `external_user_details` contains `account_status`, `country`, `email_hash`, `entity_type`, `name_hash`, `onboarded_at` and `reference_id`. `programs` contains `efs` and `cyber`, and `cyber` has its own `requirements`, `status` and `tiers`. Because `next_page` is a string here, this listing is not finished.